`sessions.archive()` in Claude Managed Agents has a side effect on workflow runs: when the call succeeds, a run that is open on the session ends. The call might instead return a 400 while a run is open, even if the session's status is `idle`, and the same 400 is possible for `sessions.delete()`. Before either operation, the client has two options. It can ask the agent to stop its runs, or it can wait until each run has ended.